Every Friday, Ravi totals appointment no-shows by hand for an outpatient clinic. He would like Claude to crunch the numbers and hand him a finished spreadsheet, and perhaps pull extra figures from an outside site along the way. The clinic's Claude Enterprise organization has activated HIPAA compliance and accepted Anthropic's Business Associate Agreement (BAA).

File creation and code execution is the Claude Enterprise feature that fits. It is covered as an Eligible Service under versions of the BAA accepted after December 2, 2025, so running the calculations and producing the file are within the agreement if the clinic accepted it after that date.

The outside figures are a different matter. Coverage of file creation and code execution excludes network access and use of external websites. Ravi can keep the Friday job within the BAA by leaving out the step in which the code reaches an external site.